A finance director reviewing a proposal to bring Claude onto the trading floor asks what would actually be different for the staff afterward. Anthropic's guide "The AI Investment Firm" states the outcome for trading and execution in terms of two groups.

Traders, according to the guide, get same-day answers to cross-asset questions. Behind that result, Claude pulls prices through market-data connectors, runs the calculations in code with the pricing tools and writes up the result.

Engineers, the guide says, can diagnose incidents faster. The reason given is that when fills or latencies look wrong, agents gather evidence from logs, tick data and configuration, and rank the likely causes. These are Anthropic's stated outcomes in the guide.